**Developer or Admin key for a chatbot backend?**

Use a Developer API key. Claude Platform has two kinds of API key, and they do different jobs. A Developer API key is the secret that lets your code call Claude, which is what a chatbot backend does when it sends requests to the Claude API. An Admin API key is for managing an organization.

You create the Developer API key on the API keys page of the Claude Console, provided your role allows it. The Claude SDK and the CLI then read it automatically from the `ANTHROPIC_API_KEY` environment variable.